The operations manager of a small publishing house is writing an onboarding guide and wants to state when Google Drive was connected to the company's Claude organization. Searching old email for an announcement has turned up nothing.

An administrator can get the date from the Claude Compliance API. The feed records a `claude_gdrive_integration_created` activity (object `ClaudeGdriveIntegrationCreated`) when a Google Drive integration is enabled for the organization.

```
GET /v1/compliance/activities?activity_types[]=claude_gdrive_integration_created
```

Each result carries a required `integration_id`, the tagged ID of the Google Drive integration, in a form such as "claude_sync_source_01HX...". The optional `created_at` field supplies the time, and `actor` shows who or what made the change. The `activity_types[]` filter cannot be combined with `exclude_activity_types[]` in the same request.